Sometimes the content you have on hand answers half of what the user asked. An application may already hold a product description but lack its pricing. With the Claude Messages API, the description can travel alongside the question while the remainder is fetched on demand, and `claude-opus-5-6` attributes each part of its answer to the matching source when citations are enabled. The setup combines a `search_result` block in the user message with a custom tool, for example `search_knowledge_base`, whose `tool_result` returns another `search_result` block holding the pricing plans.